Marcus, a hospital scheduling coordinator, has been assigned to a project with someone from another department whom he has never met. Before their first call, he wants to learn something about this person's working style.

His organization uses Cloverleaf, a service that turns personality and strengths assessments into coaching. The Cloverleaf plugin for Claude lets a user search their organization and open any colleague's personality and coaching profile. Once his Cloverleaf account is connected, Marcus can ask Claude about the colleague and read the profile there.

One limit applies. Claude only surfaces people and insights that the user is already allowed to see in Cloverleaf. If Marcus lacks permission to view this colleague in Cloverleaf, the plugin won't show the profile in Claude either.